**Q: `messages.create` with a stream flag, or a dedicated method?**

*Porting a small service to the Anthropic Ruby SDK. Which call streams from the Claude API? I was about to add `stream: true` to my existing `create` call.*

Leave the `create` call alone and switch methods. In the Anthropic Ruby SDK, streaming goes through `client.messages.stream`. The form `client.messages.create(..., stream: true)` raises `ArgumentError`, so that flag gives you an exception and no stream.

```ruby
stream = client.messages.stream(
  model: :"claude-opus-5-6",
  max_tokens: 64000,
  messages: [{ role: "user", content: "Write a haiku" }]
)

stream.text.each { |text| print(text) }
```

Here `client` is your SDK client. The returned `stream` has helpers such as `stream.text`, which yields the reply's text piece by piece.